**JSON result and exit code as evidence**

When nobody saw a Claude Code job execute, what happened has to be reconstructed afterward from what the job left behind. The JSON result is one thing to inspect, and the exit code is the other. Looking at both of them, instead of taking the outcome on faith, is the way to verify a headless run of Claude Code.